**Why the Claude for Manufacturing ERP-scope reference exists**

The ERP-scope reference (`erp-scope.md`) of the Claude for Manufacturing plugin starts from the observation that an ERP account is rarely one plant's alone. In its words, the account "is shared with other businesses, or customised field by field, or both." The authors support this with a case they say they have seen: a NetSuite account holding 515 items, where 10 were the plant's parts and the remainder were coffee and retail. ERP stands for enterprise resource planning, and NetSuite is one such system.